**Surely verifying that `anthropic` 1.x exists before pinning it is overkill? I know the major version I want.**

The check is one command, and skipping it risks a requirement that nobody can install. Before writing a pin for version 1.x of Anthropic's Python SDK, run:

```bash
pip index versions anthropic
```

Three outcomes are possible. If 1.x releases are listed, use the newest of them. If none is published, stop and report that, leaving the pin unwritten. If you can't perform the check at all, for instance without a network connection, go ahead with `>=1,<2` and flag that pin as unverified in your upgrade report.